Tracking material for performance reviews is one job that Miro's Betty Woods handed to skills she built herself. Those skills draw on her internal and external meetings and extract wins along with coaching themes. Because of this setup, Woods, who is Scaled Success Lead for Global Programs, told Anthropic that the product she built them in "even acts as my career coach." That product is Claude Cowork.